An automated check at a company that sells a restaurant reservation voice agent asserts that every trace of an encrypted file from Anthropic is gone from Google Cloud Storage the moment the file turns 28 days old. The developer wonders whether that assertion is too strict.

It is, because removal has two stages. The file is an object of Sealed Safety Data, the encrypted prompts, responses, and model reasoning that Enterprise Frontier Safeguards (EFS, in beta) writes for Claude requests to a bucket in the customer's cloud account. In stage one, the bucket's lifecycle rules delete the object after it's 28 days old. In stage two, those rules remove it permanently at least a day later. The check should treat deletion and permanent removal as separate events, and read "at least a day" as a minimum gap between them.